**Q: One of my Claude Code plugins depends on a certain version range of another. I figured the dependency is frozen forever. How would I even know if an update got skipped?**

It isn't frozen. Claude Code 2.1.119 (April 23, 2026) made plugins that are pinned by another plugin's version constraint auto-update to the highest git tag that satisfies the constraint. The dependency can move forward, as far as the constraint permits.

Skipped updates are visible too. Version 2.1.118, released the same day, began reporting cases where auto-update skips a plugin because of another plugin's version constraint. Those skips appear in two places: the `/doctor` output and the Errors tab of `/plugin`.